**How long does my server get to decide on an uploaded file, and does silence count as a yes?**

The window is your organization's own **File verdict timeout (ms)** setting. In a file check (beta for Claude Enterprise, covering some claude.ai uploads), your AI security server answers the file frame request within that time. `allow` lets the file proceed as usual. `deny` refuses that upload, so Anthropic neither stores the file nor passes that upload to Claude.

Silence isn't automatically either verdict: when your server doesn't answer, the **Failure handling** setting determines what happens. The `allow` and `deny` outcomes described here apply with **Check files** and **Enforce verdicts** on, outside shadow mode and inside the rollout percentage.